A karaoke app's developer zips up lyric-timing instructions and sample song sheets for Claude. The archive is 12 MB and unpacks to 41 MB, and the main instruction file sits at `build/output/karaoke/SKILL.md`.

The bundle is a custom Agent Skill, and it misses both structural requirements for uploading one to Claude Platform.

First comes placement. `SKILL.md` has to be at the root of the upload or at the top of a single enclosing folder. `SKILL.md` and `karaoke/SKILL.md` both qualify, and a path three folders deep does not, so the archive should be built from the `karaoke/` folder alone.

Second comes size. The total upload must be under 30 MB, counted uncompressed. The 12 MB zip size is irrelevant, since the 41 MB figure is the one that counts. Enough sample sheets have to go to bring it below 30 MB.